When a Zoom Video SDK Android app reconnects or a device changes, the app should handle that event as a first-class state transition. The same app should reconcile subscribe/unsubscribe transitions across its video, audio and share streams, and use user/session IDs as the keys for participant state. All three recommendations come from the event and state handling step of the Video SDK Android 5-Minute Preflight Runbook, found in the partner-built Zoom plugin within Anthropic's `anthropics/knowledge-work-plugins` repository.